**I was under the impression that Create Plugin Version needs the `ce-plugins` beta header. Do I have to send it?**

You don't. The Claude API's Create Plugin Version endpoint, part of the Plugins API for Claude Enterprise organizations, accepts `anthropic-beta: ce-plugins-2026-09-01` but does not require it. There is one condition: a request without that beta header must send `anthropic-version`.

This request has a version header and no beta header:

```bash
curl https://api.anthropic.com/v1/organizations/plugins/$PLUGIN_ID/versions \
    -H 'Content-Type: multipart/form-data' \
    -H 'anthropic-version: 2026-10-21' \
    -H "Authorization: Bearer $ANTHROPIC_API_KEY" \
    -F 'files[]=@/path/to/file'
```

Scripts that already send the beta header can keep it, since the endpoint accepts it. If you remove it, check that `anthropic-version` is present, as with `anthropic-version: 2026-10-21` above.